A device that the console doesn't manage is where an admin tries the connection in Claude Desktop, after setting up the chosen authentication method. The whole fleet also needs Claude Desktop 19.9903.0 or newer, and in-app Google sign-in raises that minimum to 19.28495.1. The firewall has to let devices reach the hosts shown under Inference provider hosts on the **Google Cloud (Anthropic managed)** tab. These steps come before entering Claude Models on Google Cloud (Anthropic managed) as the provider for Claude Desktop on 3P in the Enterprise Admin Console.